# Questions and Answers: A First Build with the Zoom Windows SDK

These answers follow the build-errors guide of the Zoom plugin for Claude, published in Anthropic's knowledge-work-plugins repository, for C++ apps on the Zoom Windows Meeting SDK.

**In what order do the includes of `main.cpp` go?**
`<windows.h>` leads, then `<cstdint>` and other standard headers. The SDK headers follow: `zoom_sdk.h`, `auth_service_interface.h`, `meeting_service_interface.h`, `meeting_recording_interface.h`, `meeting_audio_interface.h`, `meeting_participants_ctrl_interface.h`, `rawdata/zoom_rawdata_api.h` and `rawdata/rawdata_renderer_interface.h`. Third-party libraries such as `<json/json.h>` come next, and the app's headers come last.

**What does a renderer delegate header look like?**

```cpp
// ZoomSDKRendererDelegate.h
#pragma once
#include <windows.h>
#include <cstdint>
#include <rawdata/rawdata_renderer_interface.h>
#include <zoom_sdk_raw_data_def.h>
#include <fstream>
#include <iostream>

using namespace ZOOM_SDK_NAMESPACE;

class ZoomSDKRendererDelegate : public IZoomSDKRendererDelegate {
public:
    // ... methods ...
};
```

The auth listener header uses the same namespace line, includes `<windows.h>`, `<cstdint>` and `<auth_service_interface.h>`, and derives its class from `IAuthServiceEvent`.

**How is MSBuild called from git bash?**
The executable path is unix-style, such as `/c/Program Files (x86)/Microsoft Visual Studio/2022/BuildTools/MSBuild/Current/Bin/MSBuild.exe`. Switches take two slashes, as in `//p:Configuration=Release //p:Platform=x64`, since git bash treats a single `/p` as a path.

**What should be checked when the build fails?**
The guide's checklist covers includes first: `<windows.h>` at the top, `<cstdint>` after it in all headers and before any SDK header, the audio header before the participants header, and `zoom_sdk_raw_data_def.h` for raw data delegates. It then covers methods: every pure virtual (`= 0`) method implemented, `WIN32` defined, signatures matching exactly including `const`, and `#if defined(WIN32)` methods handled correctly.